**Decimal or binary megabytes for "Largest file size (MB)" in Inference hooks? I want the exact byte cutoff.**

Binary: for this setting, 1 MB equals 1,048,576 bytes. The field belongs to file checks (beta) in Inference hooks for Claude Enterprise, which send uploads to your AI security server for an allow or deny verdict. It takes whole numbers from 1 to 30 and starts at 30, so the default cutoff is 31,457,280 bytes. That default is also the ceiling: you can lower the value, but nothing above 30 is accepted. A setting of 10 gives a cutoff of 10,485,760 bytes.

The limit depends on the **Check files** switch. Once that switch is turned off, your size limit no longer applies.